For a dog-training coach app, every owner's conversation lives in a Claude API message thread, and the developer appends each new question to the same thread indefinitely. After one question is declined, she wonders whether the owner can simply carry on there.

The rule for message threads is to start another thread after a refusal, meaning a 200 response with `stop_reason: "refusal"`. This fits how refusals work in general, since adding turns to a conversation that still holds the declined turn usually returns another refusal. If her code manages threads by hand, it should detect the refusal through `stop_reason` and move the conversation to a different thread. If it uses the SDK's thread helper, the helper does this for her.

One case is an exception to the rule: a declined summary, where safeguards refuse the call that writes a summary of the conversation.